**Tax Season Organizer: W-9 status markers**

In year-end 1099 prep, the `tax-season-organizer` skill from Anthropic's small-business plugin has Claude check, for each payee flagged for a 1099, whether a W-9 or EIN (employer identification number) is on file in the ledger. It uses three markers:

- ✅ W-9 on file: an EIN or SSN (Social Security number) is recorded in the ledger's vendor or contact record.
- ⚠️ Missing: the W-9 is not on file and must be collected before filing.
- ❓ Unknown: the status cannot be determined from available data.